A regional sales manager at a furniture wholesaler wants to ask questions about her company's numbers in ordinary sentences. Her company keeps its business data in Zoho Analytics, and she wonders whether Claude can be connected to it.

The Claude marketplace has a listing for this, named Zoho Analytics Cloud, at claude.com/marketplace/plugins/zohoanalytics. The listing describes the offering in one line: "Zoho Analytics MCP Server lets AI assistants query and analyze business data using natural language." That matches her goal, because natural language means everyday wording of the kind she would use with a colleague.

To begin, she goes to that address and selects the "Add to Claude" link on the listing, which opens in a new tab.